**Automatic or explicit breakpoints for a Claude API cache pre-warm? I'd prefer the one-liner.**

Explicit. The one-liner, a top-level `cache_control` field (automatic caching), places the breakpoint on the last block of the request. In a `max_tokens: 0` pre-warm that block is the placeholder user message, which real requests won't contain, so they would miss the entry.

Mark the last block that the pre-warm has in common with the follow-up request, typically your system prompt or tool definitions. Here is the request body with the breakpoint on the system prompt:

```json
{
  "model": "claude-opus-5-6",
  "max_tokens": 0,
  "system": [
    {
      "type": "text",
      "text": "You are a support agent for a hotel chain...",
      "cache_control": {"type": "ephemeral"}
    }
  ],
  "messages": [{"role": "user", "content": "warmup"}]
}
```